**Tailored automation and company knowledge for MCP-enabled applications**

Automation fitted to one organization, and deep knowledge of a company's context for Claude and other MCP-enabled applications, are two things promised in a single Claude marketplace listing. The automation is attributed to custom agent workflows. The company knowledge is summed up in the phrase "enterprise memory", a role the listing invites users to give the product for their AI assistant. The product making these claims is Glean.